After lunch, Oskar returns to find a failed check and two comments on his pull request, all untouched. He had assumed Claude Code would deal with them while he was away.

What he was counting on is a watch: Claude's ongoing work on a pull request, done from his session. A watch starts at one of two moments, either after the review that `/ship` performs or when someone types `/steward`. In some cases none starts, and Claude says why.

Oskar scrolls back through the session for that explanation. The message can contain `/steward didn't start.`, `I can't watch`, or `is running on pull request`. Once he has found the cause and fixed it, he types `/ship` if the message says to run `/ship` again or his GitHub branch has no pull request. Otherwise he types `/steward`.